**The gateway is filled in on our Connection page, yet Claude Code in a developer's terminal isn't using it. Where should I look?**

Have the developer run `/status` in Claude Code, which names the setting at fault. Claude Code in the terminal doesn't use your Enterprise Admin Console connection when it can't use the gateway or base URL. Two examples of causes:

- The **Helper script** set on the **Connection** page is missing from the computer.
- The sign-in flow of your gateway or Amazon Bedrock proxy is `broker`, and you haven't allowed browser sign-in.

Other causes are possible. In these cases the session uses whatever provider and credentials are set on the computer, and Claude Code doesn't start if nothing there sets a provider.